Google Workspace accounts, aliases and mailing lists for the Model Context Protocol (MCP) project are grouped with calendars, scheduling, agendas and notifications under a single heading: meetings and communication. Discord integrations and MCP bridges for important project events are placed under that heading too. The group whose scope contains all of these items is the MCP Infrastructure Working Group.